`cargo add anthropic --features admin` turns on the Admin API methods of the Anthropic Rust SDK. Rust code needs those methods to set up customer-owned storage on Google Cloud Storage, the Enterprise Frontier Safeguards (EFS, beta) feature of Claude Platform that keeps a workspace's Sealed Safety Data in a bucket in your own cloud account. The requests then authenticate with an `org:admin` access token in `ANTHROPIC_AUTH_TOKEN`.

```bash
cargo add anthropic --features admin
```